Counting the tokens that a Claude request wrote to or read from the prompt cache requires the field name for the SDK language in use. A Go or C# program looks for `CacheCreationInputTokens` for writes and `CacheReadInputTokens` for reads. A PHP or Java program looks for `cacheCreationInputTokens` and `cacheReadInputTokens`, with a lowercase start. Both pairs correspond to the API response usage fields `cache_creation_input_tokens` and `cache_read_input_tokens`.